# Troubleshooting: `/code-review` skipped some commits on my branch

**Symptom.** You ran `/code-review` in Claude Code with no target, and the review covered fewer commits than your branch contains.

**Normal behavior.** Without a target, the review takes the commits your branch has ahead of the `origin` remote's default branch and adds your uncommitted changes to tracked files. Three cases change the point of comparison.

**Cause 1: the branch is stacked.** If the branch is part of a Graphite or git-town stack and Claude Code detects the stack, v2.1.347 or later compares against the parent branch.

**Cause 2: Claude Opus 5 at `medium` or `high` effort.** When no stack is detected, this combination of model and effort level compares against your branch's upstream. Commits you already pushed there are left out.

**Cause 3: a fork with an `upstream` remote.** On any other model or effort level, Claude Code v2.1.359 or later can compare against a remote named `upstream` so that commits already on that remote are skipped.

**Fix.** Name the range yourself. To review the whole branch, compare it with the base branch:

```text
/code-review main...my-feature
```

Other explicit targets help when you want a particular slice:

| Slice | Command |
| :- | :- |
| The 15 most recent commits | `/code-review HEAD~15..HEAD` |
| Only commit `abc1234` | `/code-review abc1234^..abc1234` |
| Pull request 1234 | `/code-review 1234` |
| A file or directory, here `src/auth` | `/code-review src/auth` |